Build engineer Chloe adds Claude Code to her team's continuous integration (CI) pipeline, and the job fails with `Not logged in · Please run /login`. The message means that no valid credential is available for the session. Nobody sits at the build machine to complete a sign-in, and her idea of logging in by hand before each run defeats the purpose of automating it.

Claude Code's answer for CI or automation, where interactive login is not possible, is `apiKeyHelper`. Chloe configures an `apiKeyHelper` script that fetches a key at startup, which gives the job its credential without `/login`. If the script returns a key that the API rejects, Claude Code shows a different error, `Invalid API key · Fix external API key`.